**A case passed on the second try. Pass or fail?**

*My eval harness for a Claude app re-runs failed cases. One failed, got re-run, and passed. How should I score it, and which transcript do I keep?*

Decide this explicitly before trusting the numbers. Any runner that can re-run a failed case needs defined case-retry semantics: a rule stating which attempt's grade, transcript and usage go into the results.

The recommended default is strict scoring per attempt. Under that rule, your case is a fail, because it passed only on retry. You can choose a different rule if you have reason to, as a deliberate decision. For cost, count every attempt, including the one that failed and the re-run.